**Timestamps across our data sources can't be reconciled. Does inspection-to-capa (Claude for Manufacturing) just give up?**

Only on correlation. Step 4 of the `inspection-to-capa` chain in Anthropic's Claude for Manufacturing plugin reads prior tickets, inspection data and production history together on one zone-aware timeline, and it verifies the clocks first. When the clocks cannot be aligned, the skill has step 4 refuse to correlate the sources. Analysis that does not depend on time still runs, and the output says which is which, so a reader can see which conclusions survive the misalignment. The skill's quick-start summary puts the rule this way:

```
→ Verify the clocks BEFORE correlating. Misaligned? Refuse, and say what survives
```